**Usual cause of the invalid request header value error**

An invalid request header value error in Claude Code means that a value meant for an HTTP request header contains a character that headers can't carry. It usually traces back to copy and paste: the credential was taken from a document or a chat, and an invisible character or a stray line break came along with it. For that reason, the fix is to retype the characters near the reported position instead of pasting from that same place again.